Roughly three hours separated the starting point and the end point of one cloud compromise: a single stolen developer token at the start, and full administrative control of the cloud environment at the end. Michael Moore used this example in December 2026, in an Anthropic article for security defenders, to illustrate the time available during an incident. The account comes from Anthropic's September threat intelligence report.